**After upgrading Python, the tool runner needs server-side compaction**

A Python agent that relied on its tool runner to summarize long Claude API conversations on the client loses that ability on SDK v1.0 or later. The setting it used, `compaction_control`, was taken out in v1.0. To keep long tasks going, the developer moves compaction to Anthropic's servers and keeps the tool runner. This is server-side compaction at a token threshold, and the edit that requests it through the `context_management` parameter is named `compact_20260112`.